**How do I read the History rows for a Claude Code scheduled task? Some say Error, most say nothing, and the filter uses other words.**

Under **History** on a cloud scheduled task's detail page (the feature is in research preview), each finished run's row ends with **Error** if the run failed, **Cancelled** if it was cancelled, and neither word if it succeeded. The **Status** filter covers the same three outcomes under the names **Failed**, **Cancelled** and **Succeeded**, so an **Error** row corresponds to **Failed** and an unmarked row to **Succeeded**.

These outcomes describe how the session ended. They don't tell you whether Claude completed the work your prompt describes. To learn that, open the run and read its transcript.